**What has changed in prompting and what has not**

Anthropic's November 10, 2025 guide, "Best practices for prompt engineering for 2026", separates habits that have lost ground from those that still apply.

| Topic | Earlier situation | Position in the guide |
|---|---|---|
| XML tags, which mark off sections of a prompt | Once a recommended way to add structure | Less necessary with modern models |
| Role prompting, which assigns the model an expert persona | Popular with earlier models | Heavy role prompting is less necessary; start with explicit, clear instructions |
| Long contexts | Models struggled to attend equally to every part, the "lost-in-the-middle" issue | Modern models, including Claude 4.x, have significantly improved context awareness that helps address it |

Relying on outdated techniques is one of six common mistakes that Anthropic lists. The other five concern the writer's habits: over-engineering a prompt, ignoring the basics, assuming the AI reads minds, using every technique at once and forgetting to iterate. On the basics, the guide warns that advanced techniques will not help if the core prompt is unclear or vague. On mind reading, it notes that ambiguity gives the AI room to misinterpret.

Layout advice also survives the gains in context awareness. For long contexts, Anthropic still recommends a clear structure, with the details that matter most placed at the start or the end.

The standing of the skill itself is unchanged as well. Attention has shifted toward context engineering, but Anthropic says prompt engineering keeps its importance as a fundamental building block within it. Each prompt shapes AI behavior together with system instructions, attached files and the history of the conversation.